# Design note: tracing startup for a Go command-line tool that calls Claude

**Context.** Our release-notes generator calls the Claude API through the Anthropic Go SDK. While developing it we want to see OpenTelemetry spans (timed records of operations) in the terminal.

**Decision.** The tool uses the stdout exporter, which prints each span to the console, and performs all tracing setup in `main` ahead of client use.

```go
exporter, err := stdouttrace.New(stdouttrace.WithPrettyPrint())
if err != nil {
    panic(err)
}
provider := sdktrace.NewTracerProvider(sdktrace.WithSyncer(exporter))
defer provider.Shutdown(ctx)
otel.SetTracerProvider(provider)
otel.SetTextMapPropagator(propagation.TraceContext{})

client := anthropic.NewClient()
```

**Dependencies.** The setup draws on four OpenTelemetry packages, the last imported under the alias `sdktrace`:

```go
import (
    "go.opentelemetry.io/otel"
    "go.opentelemetry.io/otel/exporters/stdout/stdouttrace"
    "go.opentelemetry.io/otel/propagation"
    sdktrace "go.opentelemetry.io/otel/sdk/trace"
)
```

**Ordering.** The SDK's tracing relies on the tracer provider, the object that creates spans and hands them to the exporter. Registration has to happen before the first call that should be traced, which is why the block sits at the top of `main`. Keeping it in `main` also means that the deferred `provider.Shutdown(ctx)` runs when `main` returns.

**The propagator line stays.** A later cleanup might mistake `otel.SetTextMapPropagator(propagation.TraceContext{})` for boilerplate. It is required for connected traces, because Go's OpenTelemetry library starts with no propagator registered. Removing it stops the SDK from sending the `traceparent` header, and Claude API spans then cannot become part of the tool's trace.